**The `~/.claude` directory as a data store in Claude Code**

`~/.claude` is the Claude Code directory in your home folder. It holds the configuration you author, and Claude Code also writes its own application data there while sessions run. That data is stored as plaintext. Whatever passes through a tool ends up in a transcript on disk, including the contents of files, the output of commands, and text you pasted.